# Worked Example: Two Requests About the Harringtons

This example follows the instructions that the `portfolio-rebalance-review` skill, part of Anthropic's Claude for Financial Advisors plugin, gives Claude.

**First request.** An advisor types "rebalance the Harringtons". The wording fits the trigger "rebalance [client]". Other phrases would have started the same skill: "portfolio review", "drift analysis", "rebalance rationale", "how is [client]'s portfolio positioned", "map [client] to a model", or the command "/portfolio-rebalance-review".

Suppose the name search returns two households called Harrington. Under the disambiguation rule that all skills in the plugin share, Claude must list both candidates and ask which is meant before it pulls any data. It may never go ahead on a matching name alone.

After the advisor picks one, Claude does not ask whether to start, because the skill regards its own invocation as the go-ahead. Claude instead notes up front that the review can take a few minutes once portfolio data begins flowing across steps. "The Harringtons" names the household, so the household is the subject, and Claude should not shrink the review to one account.

**Second request.** The advisor asks for a drift analysis of "the Harrington IRA". The subject is now that single account, and Claude is not to expand it silently to the whole household. The drift denominator, the flags and the memo all refer to the IRA.

The skill calls this taking the advisor's grain literally, grain being the level at which the review is run. Household and account are equally valid subjects. The advisor's firm sets which one applies, since firms vary in whether compliance and risk tolerance are judged per household or per account.